A neuroscientist has thousands of unlabeled cells and access to an atlas that experts annotated. She would like her cells to take their type names from that atlas.

Workflow 2 of `scarches_mapping.md`, the scArches reference in the scvi-tools skill of Anthropic's bio-research plugin, transfers cell type labels from a reference to a query (the new dataset). It has a requirement: the reference must be a scANVI model trained with labels.

```python
reference_scanvi = scvi.model.SCANVI.load("scanvi_reference/")

adata_query.layers["counts"] = adata_query.X.copy()
adata_query = adata_query[:, reference_scanvi.adata.var_names].copy()

scvi.model.SCANVI.prepare_query_anndata(adata_query, reference_scanvi)

query_scanvi = scvi.model.SCANVI.load_query_data(
    adata_query,
    reference_scanvi
)

query_scanvi.train(
    max_epochs=100,
    plan_kwargs={"weight_decay": 0.0}
)
```

The order matters for following the workflow: `prepare_query_anndata` comes first, then `load_query_data` creates the query model, and then fine-tuning runs with `max_epochs=100` and a weight decay of `0.0`.